A tempting find-and-replace during the upgrade to Claude API version `2026-10-21` turns every removal of `X-Api-Key` into a removal of `Authorization`. Where the removal existed to leave only an authentication token on the request, that edit takes the token away. Delete such code in the Python, TypeScript, Go, PHP or Ruby SDK. A client now holds a single credential, which must be the token. An environment containing both variables, with nothing passed in code, makes the client choose `ANTHROPIC_API_KEY` over `ANTHROPIC_AUTH_TOKEN`.